# Decision guide: disconnect, stay connected, or use a cloud session

A Claude Desktop SSH session runs Claude Code on a remote machine, and its task can continue after Desktop disconnects. Whether disconnecting is a good idea depends on the task. Ask these questions in order.

**1. Is it unacceptable for the task to stop?**
Start a cloud session instead of an SSH session. With a Claude account, an SSH task depends on a sign-in that Desktop sets up on the remote machine, and Desktop doesn't display how much time that sign-in has left.

**2. Will the task take longer than six hours?**
Stay connected. Desktop must keep running, and your computer must remain awake and online with the lid open, so that Desktop can renew the sign-in. Check your logins too: neither the remote machine nor any jump host should prompt for a password, passphrase, or code, because Desktop needs to reconnect after a network loss.

**3. Does your organization restrict which folders sessions may use?**
Stay connected. Without the connection, Claude can fail to read or edit files.

**4. Will the task start a workflow?**
Stay connected, because a new workflow can fail while Desktop is disconnected.

**5. Will the task call a connector from your Claude account?**
Stay connected. Connector calls usually pass through Desktop, so they can fail when Desktop is away.

| Situation | Choice |
| - | - |
| The task must not stop | Cloud session |
| The task needs more than six hours | SSH session with Desktop connected and the lid open |
| Folder restrictions, a workflow, or a connector | SSH session with Desktop connected |